**Pairing session: moving a Ruby loop onto Message Batches**

Ines and Tomas were converting a Ruby script that sent product descriptions to the Claude API one at a time. They wanted a Message Batch, which submits all the requests together. Tomas typed the first draft with the Claude Ruby SDK:

```ruby
requests = products.map do |sku, description|
  {
    custom_id: sku,
    params: {
      model: :"claude-opus-5-6",
      max_tokens: 16000,
      messages: [{ role: "user", content: "Summarize: #{description}" }]
    }
  }
end
batch = client.messages.batches.create(requests: requests)
```

"So each request is a hash with two keys," he said. Ines agreed: `custom_id` labels the request, and `params` holds the ordinary message parameters.

Tomas wondered whether the label mattered, since he could line results up with `products` by position. Ines said that would mismatch them, because results arrive in any order. The SKU would come back as `entry.custom_id`, and they should key their output on it.

Next he reached for the `BaseModel` class the old script used. "Not inside `params`," Ines said. A batch's `params` accept neither a `BaseModel` class nor a `BaseTool` class. They would pass hashes instead, and calling `.to_json_schema` on the class would give them its schema.

His last question was about a beta feature they might add later. Ines explained that two things would change. The calls would go through `client.beta.messages.batches`, and the `betas:` argument would sit beside `requests:` in the call.